Claude Code's sandbox on macOS and Linux was changed in version 2.1.346 to keep Claude Code's own program read-only. The change affects projects that install Claude Code or the Agent SDK as a package. For those projects, the changelog says to update that package outside the sandbox, and to run this command outside it as well:

```bash
npm ci
```